**`/tasks` and `/background` in Claude Code**

`/tasks` lists the background work of the current Claude Code session. The list includes subagents, to which Claude delegates side tasks, and it also covers subagents that have already finished. `/background` acts on the session as a whole: it detaches the entire session, which keeps running as a background agent, and your terminal becomes free for other use.